**Q: We turned on identity provider management last week, and now our Claude Tag channel managers say "Not in effect." Do I have to re-add everybody?**

No. The channel manager role and its group are kept, so you don't need to add the managers again.

What changed is their access level. When identity provider management is turned on after channel managers were added, the next sync sets every member's level from your group mappings. Managers you moved by hand to the **Custom roles** level, the only level on which this Enterprise plan role works, show **Not in effect** until a mapped group covers them. Put those managers in an identity provider group and map it to **Custom roles**; you can't fix it on the Members page while the identity provider manages levels.